Twelve models are supported by client-side fallback, the beta Claude Platform SDK middleware that resends a refused request to fallback models chosen by the developer. Grouped by family, the model IDs are:

- Fable: `claude-fable-5-2`, `claude-fable-5-1`, `claude-fable-5`
- Mythos: `claude-mythos-5-2`, `claude-mythos-5-1`, `claude-mythos-5`
- Opus: `claude-opus-5-6`, `claude-opus-5-5`, `claude-opus-5`
- Sonnet: `claude-sonnet-5-6`, `claude-sonnet-5-5`
- Haiku: `claude-haiku-5-5`